A write-up of what clicked is something Claude can produce once you have worked through an inline visual, the diagram or interactive view it built inside a chat answer. Ask Claude to write up what made sense, and it returns a paragraph that you can edit and add to your notes.